`allowAgentAnnotation` and `allowCustomerAnnotation` are Zoom Cobrowse SDK settings that decide who may annotate the shared page during a co-browsing session. The customer page in the Zoom plugin's customer support co-browsing guide (anthropics/knowledge-work-plugins) turns the first on and the second off. With that combination, the support agent can highlight fields and the customer cannot annotate. Both values sit in the `settings` object that the page passes to `ZoomCobrowseSDK.init`.

```javascript
allowAgentAnnotation: true,    // Agent can highlight fields
allowCustomerAnnotation: false, // Customer can't annotate
```